While building a refactoring tool for her agency's clients, Amara hits behavior in the TypeScript Claude Agent SDK that looks like a defect. She also has an idea for a capability that the package lacks. So far both have lived in a private notes file that no one at Anthropic will ever see.

GitHub issues are the channel for both. Bug reports and feature requests for the TypeScript Claude Agent SDK, the npm package `@anthropic-ai/claude-agent-sdk` for building AI agents with Claude Code's capabilities, are filed in the `anthropics/claude-agent-sdk-typescript` repository. Amara opens https://github.com/anthropics/claude-agent-sdk-typescript/issues and files an issue for the bug and another for the feature she wants. Anthropic welcomes this feedback.